**I diffed two consecutive requests looking for the edit behind a `foreign_prefix` failure and can't pin one down. What am I missing?**

You're hunting for the wrong kind of bug. On Claude API models with preserved thinking, such as Claude Fable 5.1, each `thinking` block's `signature` records the conversation that produced it. A failure reported as `kind=unrelated` / `pattern=foreign_prefix` means that the block came from a different conversation altogether.

That points to session keying, not to a prefix edit like truncation or a re-rendered system prompt. Somewhere your app stores or loads history under a key that lets one conversation's assistant turns end up in another. Fix the session key so that conversations stay apart.